`client.organization.plugins.create` (Anthropic Python SDK, Claude Enterprise Plugins API) sends a bare file object under its base name only. For individual files this drops the manifest's directory, and the manifest is then not found. Pair each file with its path in a `(filename, file)` tuple:

```python
with (
    open(".claude-plugin/plugin.json", "rb") as manifest,
    open("skills/account-research/SKILL.md", "rb") as skill_md,
):
    plugin = client.organization.plugins.create(
        files=[
            (".claude-plugin/plugin.json", manifest),
            ("skills/account-research/SKILL.md", skill_md),
        ],
    )
```

One archive opened in `"rb"` mode can be passed as `files=[archive]` instead.